On Claude Fable 5.2 (`claude-fable-5-2`), fast mode speeds up the model's output. It applies to Messages API requests on Claude Platform and is charged at premium pricing. For reference, the model's base prices are $8 per million input tokens and $40 per million output tokens, and its comparative latency within the current lineup is rated moderate.